A solo developer sells a grant-writing agent built on the Claude API. Each task is long, and her eval (the set of tasks that checks quality) is costly to run even once. To see the measurement noise she would run the current setup twice, beside the changed setup, and her testing budget can't hold that.

She doesn't have to drop the repeats. When the budget can't cover repeated runs on the whole eval, a latency change can be tested on a slice of it. She picks a subset of tasks, runs the current setup twice on it to see the noise, and runs the changed setup on the same tasks in the same run.

The slice limits what she can claim. Its result is a direction, such as "this looks faster", and she shouldn't quote it as a number of seconds or a percentage saved.